**`CN=MCP Tunnel CA`: the certificate authority for "Your own CA"**

`CN=MCP Tunnel CA` is the subject of the CA that you create for one Claude Enterprise MCP tunnel under the "Your own CA" option. Run the command in a new, empty directory. The CA lasts 5 years, and you replace it more than 90 days before it expires.

```bash
(umask 077; openssl req -x509 -newkey ec -pkeyopt ec_paramgen_curve:secp384r1 \
  -pkeyopt ec_param_enc:named_curve -nodes -sha384 -days 1825 -keyout ca.key -out ca.crt \
  -config <(printf '%s\n' '[req]' prompt=no distinguished_name=dn x509_extensions=ca \
    '[dn]' 'CN=MCP Tunnel CA' '[ca]' basicConstraints=critical,CA:TRUE,pathlen:0 \
    keyUsage=critical,keyCertSign,cRLSign subjectKeyIdentifier=hash))
```